# Troubleshooting: `Not logged in` with an Agent SDK session store

**Symptom.** A Claude Agent SDK run with a session store (a `SessionStore` adapter that mirrors transcripts to external storage) fails with `Not logged in`. Both causes below involve the Claude Code subprocess running under a temporary config directory.

## Cause 1: you pointed `CLAUDE_CONFIG_DIR` at a temp directory

Setting `CLAUDE_CONFIG_DIR` in `options.env` to a new, private temp directory keeps a fresh session from leaving a transcript on local disk. The run then fails if you sign in with a claude.ai login or with an `apiKeyHelper` in your user `settings.json`. Pick one fix:

* Set `CLAUDE_CODE_OAUTH_TOKEN` in `env` to a long-lived token from `claude setup-token`. This applies if you run the agent yourself under your own Claude subscription.
* Set `ANTHROPIC_API_KEY` in `env`.
* Copy the files you sign in through, such as OAuth credentials or the user `settings.json` with its `apiKeyHelper`, from your usual config directory into the temp directory.

In TypeScript, check too that `process.env` is spread into `env`, because that option replaces the subprocess environment. A run resumed from the store doesn't need the setting at all, since it deletes its own local copy.

## Cause 2: a resume from the store didn't receive `settings.json`

For a resume from the store, the SDK creates its own temporary config directory and seeds it from your real one.

* **Python** copies only credentials and `.claude.json`, so an `apiKeyHelper` in the user `settings.json` is left behind. One in managed or project settings keeps working, because Claude Code reads those files from locations that `CLAUDE_CONFIG_DIR` doesn't affect.
* **TypeScript** copies credentials, `.claude.json` and the user `settings.json`, so `apiKeyHelper` works. Before Agent SDK v0.3.222 it copied only the first two, so check your version.